Web search, web fetch, code execution, MCP connectors, advisor and tool search make up the server tools that a request inside a Message Batch can use. A Message Batch is a group of Messages requests that Claude's Message Batches API processes asynchronously, and all of the server tools work in it. The batch worker drives them with the same server-side agentic loop that the synchronous Messages API uses.